The rate limit use section is a separate part of the Usage page in the Claude Console (platform.claude.com/usage). It visualizes input and output tokens per minute against the overall rate limit, either ITPM (input tokens per minute) or OTPM (output tokens per minute). The data is shown per model, and the dropdown in the section's upper left corner changes which model's rate limit metrics appear. Developer, Billing, and Admin users can view it.